# How to manage Claude Platform resources from a repository and choose a key for CI

The `ant` CLI gained the `ant apply` command in version 1.30.0, released September 3, 2026. It creates and updates agents, environments, skills, memory stores, and deployments from files kept in your repository.

**1. Describe the resources.** Write a file for each resource.

**2. Apply them.** Run the command, read the plan that it prints, and approve it.

```bash
ant apply
```

**3. Commit the lockfile.** The command writes `claude-lock.json`. With that file committed, later runs update the same resources instead of creating new ones, whether they happen on your machine or in CI.

```bash
git add claude-lock.json
git commit -m "Add ant apply lockfile"
```

**4. Pick a key type for automation.** The Claude Console offers personal keys and service account keys. A personal key acts as you, with your permissions, and stops working when you leave the organization. A service account key acts as a service account, with that account's permissions, and stops working when the account is archived. A shared pipeline should outlast any one engineer's membership, which favors a service account key. Both types help organization admins track usage for each account and ensure that key usage is legitimate. Workspace API keys are still supported as a legacy option.

**5. Pick a scope.** Either key type can be scoped to a single workspace or to the organization. A pipeline that touches one workspace fits the single-workspace scope. An organization-scoped key reaches further: it works on admin endpoints and in any workspace where its account is a member and can use the API.